Accepting the Platform Zero Data Retention terms in Anthropic's Verification Portal gives a company with Legacy ZDR access with zero data retention (ZDR) to the Claude models that its terms cover. Once on, that access applies to every workspace without 30-day retention in the organization that serves the company's customers ("end customers"), and the Default Workspace is included. For that reason, set up the workspace for end customers who aren't eligible before sending their requests to these models.